**Q: Claude changed to a folder outside my project using PowerShell in Claude Code, and the next command was back in the project root. Why? Can I make that happen every time?**

That is the default behavior of Claude Code's PowerShell tool. When a foreground PowerShell command in the main session ends outside your working directories, Claude Code resets to the project directory.

To get a reset after each command, set this variable:

```
CLAUDE_BASH_MAINTAIN_PROJECT_WORKING_DIR=1
```

Although the name contains `BASH`, this is the variable to use for PowerShell commands. With it set, Claude Code returns to the project directory after every command, not only after one that finishes outside your working directories.